**Q: Can I have root-cause-capa just save the 8D to a file and skip the long reply?**

Not as a replacement. This Claude for Manufacturing skill tells Claude to print every document it produces, such as the 8D corrective action report, in full in the reply. An extra saved copy is fine as Word or Excel, never `.txt`, but a file in place of the reply is not. The person reads the reply, and a document that exists only on disk has been neither seen nor checked.

Related rules from `shared/replies.md` apply as well. A record handed to another skill is saved and summarised, never pasted as raw YAML. The name on an approval is asked for and is never taken from the account.